Tracing an answer back to the original thread is possible when every search result shows where it came from. Source, title, link and relevance score are attached to each result for that reason in the BiggerPockets plugin, which lets Claude users search BiggerPockets' real estate investing forum discussions and blog articles in natural language. The results it returns are a mix of keyword matches and semantic (meaning-based) matches.